**Inspecting an installed Claude Code plugin**

Once a Claude Code plugin is installed, its files sit in a cache path organized by marketplace, plugin and version: `~/.claude/plugins/cache/<marketplace>/<plugin>/<version>/`. To check what that installed copy contains, including its hooks and their events, agents, skills, commands, and MCP and LSP servers, ask Claude Code for its `Component inventory`. This is the same report you can produce from a clone before installing, and the shell command that prints it is:

```bash
claude plugin details <plugin name>
```